Marcus, a backend developer at a 600-person insurer, sees the capacity plan for Claude Code and worries. His old five-person startup budgeted 200k-300k tokens per minute for each engineer, and his new employer budgets 10k-15k. He assumes his big refactoring sessions will be throttled at that figure.

Those numbers are Claude Code's recommended tokens per minute (TPM) per user for sizing a Claude Console (API) organization. The recommendation falls as the team grows because, in larger organizations, fewer users tend to be running Claude Code at the same time.

The per-user figure is a planning share and not a personal ceiling. The rate limits apply at the organization level rather than per individual user. When his colleagues aren't actively using the service, Marcus can temporarily consume more than his calculated share.